Asking `claude-opus-5-6` to visit a site and report what it finds takes one small addition to an ordinary Messages API call. In the Python SDK, the request looks like this:

```python
response = client.messages.create(
    model="claude-opus-5-6",
    max_tokens=2048,
    tools=[{"type": "browser_toolset_20260801"}],
    messages=[
        {"role": "user", "content": "Open example.com/docs and summarize the page."}
    ],
)
```

Here `client` is `anthropic.Anthropic()`. Notice that the tool entry carries only a `type` and omits `name`. That lone entry, `browser_toolset_20260801`, turns on Claude Platform's browser use tool, whose calls your application executes in its own browser.